**Upgrading old Claude Opus 4.5 and Claude Opus 4.1 integrations to Claude Opus 5.6. Which beta headers can go?**

Claude Opus 5.6 needs fewer headers than those models. What to remove depends on the starting point:

- **Either model:** remove `interleaved-thinking-2025-05-14`.
- **Claude Opus 4.5:** drop `effort-2025-11-24` as well.
- **Claude Opus 4.1:** also drop both `token-efficient-tools-2025-02-19` and `output-128k-2025-02-19`.

One header gets replaced instead: `fine-grained-tool-streaming-2025-05-14` gives way to `eager_input_streaming: true` on each user-defined tool that needs fine-grained streaming.

After the cleanup, see whether each request still relies on any beta feature. When none remains, switch that call to the SDK's standard Messages method.